**The `id` field of a Message Batch**

The `id` field is the unique object identifier of a Message Batch, the object that the Claude API returns from Create a Message Batch (`POST /v1/messages/batches`). It is a string, and in the example response it begins with the prefix `msgbatch_`:

```json
"id": "msgbatch_013Zva2CMHLNnXjNJJKqJ2EF"
```

Anthropic warns that the format and length of IDs may change over time, so neither the prefix nor the number of characters is a guarantee. The batch `id` differs from `custom_id`, which the developer supplies for each request inside the batch.